**I assumed that having several prompts vote on an answer only makes sense for content moderation. Does it have other uses?**

It does. Voting is an approach to parallelization in which several prompts assess the same material, and Anthropic's "Building Effective AI Agents" guide says it works well for two jobs. One is reviewing code for vulnerabilities with several different prompts. The other is the moderation case: evaluating whether content is appropriate by using multiple prompts. For content appropriateness, the guide mentions using different vote thresholds to balance false positives and false negatives, so the number of votes required becomes the setting that trades one kind of error against the other.